Excluded categories are refusal categories that server-side fallback, a Claude API beta, never retries. The rule holds for both forms of the `fallbacks` field. Under `"default"` routing, a refusal in such a category stands as the response. With a list of models, it doesn't matter whether the requested model or one of the fallback models produced the refusal: the API returns it and leaves the remaining entries untried.